A tutoring company's developer has been trimming long Claude conversations with his own script, and he wants to learn which models can manage growing context on the server instead. The Claude API's beta Models API reports this in two separate places in the `GET /v1/models` response.

`capabilities.compaction` covers server-side compaction, meaning the top-level `compaction` parameter, plus the accepted `compaction.type` values. Its `summarize` entry shows whether the summarize type is supported, and the whole object can be `null`.

`capabilities.context_management` covers context management and its strategies: `clear_thinking_20251015`, `clear_tool_uses_20250919` and `compact_20260112`, each of which can be `null`. Because `compact_20260112` belongs to context management while `summarize` belongs to compaction, he checks the object that matches the feature he plans to send.